The `compaction` stop reason counts as a continue signal in a manual agentic loop (your own code calling the Claude API and running tools) once you set `pause_after_compaction`. Append that turn's entire `response.content`, just as for `tool_use` and `pause_turn` turns, and send the next request. Do not execute tools for it, because execution belongs only to `tool_use`. In Python:

```python
keep_going = response.stop_reason in ("tool_use", "pause_turn", "compaction")
run_tools_now = response.stop_reason == "tool_use"
```